Raj looks after the machines on which his company runs Claude Code sessions itself. Their repository clones are often out of date, and the first time a session pushes a new branch, it uploads the whole tree even though only a few commits are new.

Claude Code 2.1.257 addressed this in the self-hosted runner's git setup command:

```
claude self-hosted-runner --configure-git
```

The command now also enables git push negotiation, in which git works out with the remote what it already has before sending. As a result, the first push of a new branch from a stale clone uploads only the new commits instead of the whole tree. Raj runs the command with version 2.1.257 or later to get push negotiation turned on for his runners.